The Claude for Legal README, which documents Anthropic's plugins for legal workflows, notes that the law in many of the areas the plugins cover is "unsettled and evolving." It also assigns responsibility for the legal positions taken in work product. That responsibility belongs to the attorney using the plugin. It does not belong to the plugin, and it does not belong to Anthropic.